Amara runs the cloud accounts at a university lab that uses Claude through Google Cloud. She has to edit the settings for where the lab's traces are exported, and she has been searching her password manager for an Anthropic API key to put in the request.

That key isn't what this call uses. On Google Cloud (Anthropic managed), Update a Telemetry Destination, a beta Claude API operation on an organization's OTLP/HTTP endpoint for OpenTelemetry spans, authenticates with a Google access token from Application Default Credentials. The token goes in the `Authorization` header:

```bash
-H "Authorization: Bearer $(gcloud auth application-default print-access-token)"
```

The shell runs the `gcloud` command and inserts its output as the Bearer token. The direct Claude API puts `$ANTHROPIC_API_KEY` in that same position. Amara's request goes to the `claude.googleapis.com` host, under the project held in `ANTHROPIC_GOOGLE_CLOUD_PROJECT`.